**No more pasting a long install script**

Yuki keeps a 200-line Bash file on her laptop that installs her project's tools. Each time it changed, she copied its text and pasted it into the settings for her Claude Code cloud environment, then wondered what it was printing as a session started.

That file is the cloud environment's setup script, and Claude Code 2.1.310 (October 23, 2026) addressed both annoyances for cloud sessions. It added a Choose file button that loads a cloud environment's setup script from a file, so Yuki picks her file instead of pasting. It also improved the session start checklist to show the setup script's output in a scrolling box, where she can read what her install steps print. In the same release, the cloud environment dialog began opening the setup script editor from a row.